Subagents in Anthropic's orchestration mode example (Claude API, Python SDK, `claude-opus-5-6`) are told to check facts by running shell commands rather than guessing. Those commands execute locally, through handler code in the example file. Offering the capability to the model takes a two-key dictionary passed in the request's `tools` list:

```python
BASH_TOOL = {"type": "bash_20250124", "name": "bash"}
```

The `name` is `bash`, and the `type` value `bash_20250124` identifies the bash tool that Anthropic defines.